Connecting Claude Code to an outside tool can start with a plain request. Tell Claude "set up an MCP connector for Linear in this repo", naming GitHub or Jira instead if that is what your team uses, and it produces the config for you. Among MCP connectors, the links between Claude Code and other tools, the one with the most leverage and the one to add first is your issue tracker.